**How to generate clinic forms with `/draft` in Claude for Law School Clinics**

Claude for Law School Clinics is the `legal-clinic` plugin in Anthropic's GitHub repository anthropics/claude-for-legal. It is built for clinics where law students, supervised by clinical professors, provide free legal services to people who can't afford representation. These steps cover producing a first draft of a form.

1. **Skip `form-generation`.** That skill is deprecated. During the plugin's v2 rebuild it was folded into the draft skill, which lives in `skills/draft/`. The file `legal-clinic/skills/form-generation/SKILL.md` remains only as a redirect for migration, and its frontmatter (the metadata block at the top of the file) sets `user-invocable: false`.

2. **Run the draft command.** Replace the bracketed placeholder with the kind of document you need:

   ```
   /draft [document type]
   ```

3. **Use it for forms and for other documents alike.** The `/draft` command handles first-draft generation for all clinic documents. Form population is part of that work, with asylum applications, eviction answers and protective order petitions among the examples. The command works from practice-area templates and applies jurisdiction-aware formatting.

4. **Read the full workflow if you need detail.** It is documented in `skills/draft/SKILL.md`, not in the old `form-generation` file.

5. **Send the result through review.** The plugin's README states that every output is a draft for student analysis and attorney review, and that outputs are marked, gated and logged. A student reasons through the draft and a supervising attorney reviews it. According to the README, nothing leaves the clinic without going through the supervision model that the professor set at setup.